Working through files on many potential buyers is not very different from traversing a very large codebase, and the codebase problem seemed already solved in coding. That was the reasoning of Ori Eldarov, CEO of the investment bank OffDeal, whose team had been looking into structured note-taking, auto-summarization and custom compaction. An early blog post pointed them to a toolkit with context management built in, including automatic compaction and subagent orchestration, which freed them to focus on banking workflows instead of workarounds. The toolkit was the Claude Agent SDK.